Two questions about a Claude model map to two fields in the Models API. Can code inside the code execution sandbox call the other tools in a request, as programmatic tool calling does? The top-level `capabilities.code_execution` value reports that. Will the model accept the code execution tool at all? For this check ahead of a request, the value to read sits under server tools, at `capabilities.server_tools.code_execution.supported`, and the top-level field is no substitute for it.